A platform lead wants to decide which model her team's helper agents use in Claude Code, rather than reminding everyone to ask for it each time. A mod, a Claude Code plugin whose hooks respond to events, can make that choice with a hook on `agent.spawn`. The event fires before an agent team teammate starts and before most subagents start.

Inside the hook, she passes the event `e` on through `next` with the model replaced:

```js
next({ ...e, model })
```

Two limits affect her plan. A fork keeps its parent's model, so the hook can't change it there. And on Claude Code v2.1.299 or later the hook also runs when a finished or stopped subagent resumes, but Claude Code ignores a changed `model` for that resumed run. The choice applies to agents that are starting.